**In the anthropics/commerce-agents travel example, does searching with a date really change the results, or is the date just decoration?**

It changes them. `MockTravel`, the class in `api/mock_travel.py` that serves as the example's `StorefrontBackend` over the fixtures, enforces a `travel_date` filter as availability. A dated result comes back as a quote with extra fields: `free_cancellation_until` when the item is refundable, a `date_flex` rate strip, and `units_left_for_dates` when three or fewer rooms remain. Booking also follows the planned trip: the first `add_to_cart` for a stay books the nights planned in the itinerary, which the code represents as a `TripPlan`.